An estimator told Claude to start a new manifold from a similar part's model. The geometry estimate comes back labeled C2 rather than B, with a note that the prior model was not there, and he wonders whether the label is a mistake.

It is deliberate. The rfq-to-quote skill in Claude for Manufacturing tells Claude to name the path that actually ran. Path B adapts a different prior part's model; path C2 builds the model from the customer's drawing. When a path B line ends up built from the drawing because the prior model was not there, it is reported as C2 with the reason, never as path B.

The skill gives its reasoning: calling the line B "would tell the estimator a prior part's proven geometry was reused when it was not." The C2 label tells him the manifold was built from the drawing.